**`/claude-for-msft-365-install:update-user-attrs`**

`/claude-for-msft-365-install:update-user-attrs` writes per-user config for the Claude Office add-in, and it does so via Microsoft Graph extension attributes. It is one of the commands of `claude-for-msft-365-install`, the plugin in Anthropic's `anthropics/financial-services` GitHub repository that admins use to configure the add-in to call their own cloud (Vertex AI, Bedrock, or an LLM gateway) instead of Anthropic's API.